**Test document sailed through despite a deny rule. Inference hooks are supposedly enforcing. Checklist?**

For file checks (beta) in Inference hooks on Claude Enterprise, look at six things:

1. **Recent errors**.
2. The rules on your AI security server.
3. **Enforce verdicts**, because nothing is sent while it's off.
4. **Mode**, because a deny blocks nothing in **Shadow mode**.
5. **Requests inspected (%)**, because files outside the sampled percentage proceed uninspected.
6. **Who is inspected**.

Also rule out a flawed test. Setting changes take about a minute to reach every Anthropic server, and a plain text or code file might get no file check in the first place.